**Q: I gave Claude a calculator tool and expected a final answer, but generation stopped early with `tool_use`. What am I supposed to do?**

`stop_reason: "tool_use"` in a Messages API response means Claude is calling a tool. Your application runs the tool, then returns the output in a `tool_result` block whose `tool_use_id` matches the `id` of the `tool_use` block. For a call with the id `toolu_123`, the reply message looks like this:

```json
{
  "role": "user",
  "content": [
    {"type": "tool_result", "tool_use_id": "toolu_123", "content": "6912"}
  ]
}
```

You may also see a server tool call that is still missing its result block. That call completes in a later response. These steps cover requests without Resumable Messages (beta); a request that enables that feature follows its own handling for `tool_use`.